An organization, an environment, an account, or an agent can each be the scope to which a Claude Code agent proxy profile (a reusable bundle of access policy) is bound. Once bound, the profile's policy applies to the Claude Code sessions within that scope. The Compliance API reports the kind in `scope_kind` as "organization", "environment", "account", or "agent", the scope's identifier in `scope_id`, and the profile in `profile_id`. GET `/v1/compliance/activities` returns this event under the type `ccr_agent_proxy_profile_bound`.